A platform engineer looks after forty repositories and is giving one of them access to AWS for security scans. He wants that repository, and only its intended runs, to be able to take on the access.

For the Claude Security plugin's GitHub Action on Amazon Bedrock, he creates an IAM role for that job alone, trusting the account's GitHub OIDC provider. Its trust policy requires three conditions with `StringEquals`, each key starting with `token.actions.githubusercontent.com:`.

- `aud`: `sts.amazonaws.com`
- `repository_id`: the repository's numeric ID
- `sub`: each full subject, meaning `<subject>:pull_request`, and `<subject>:ref:refs/heads/<branch>` for each branch of a scheduled or manual scan

These commands print `<subject>`, then the owner ID and repository ID:

```bash
gh api repos/OWNER/REPO/actions/oidc/customization/sub --jq .sub_claim_prefix
gh api repos/OWNER/REPO --jq '.owner.id, .id'
```

He saves the role's ARN in the variable `AWS_ROLE_TO_ASSUME`.